`<plan> </plan>` XML tags are the output format that the Claude Cookbook's chief of staff notebook requires from its Claude Agent SDK (Python) agent in plan mode (`permission_mode="plan"`). The prompt demands the entire plan inside those tags in the response text and bans Write, Edit and other file-saving tools, so extraction is reliable. The agent, configured as `claude-opus-5-5`, may still save with the Write tool despite the instructions. The prompt includes these lines:

```text
1. **DO NOT use the Write tool** - Output your plan directly in your response text
2. **DO NOT save to any files** - I will handle saving the plan myself
3. **Wrap your ENTIRE plan inside `<plan> </plan>` XML tags** in your response
```